A logistics startup has two pieces of Claude code. One is a support widget that calls the Messages API directly, and the other is a route-planning agent built on Claude Managed Agents. The team wants both on Claude Opus 5.6 and assumed one set of instructions would cover them.

They need two paths. The Claude Opus 5.6 migration guide is written for Messages API code, so it applies to the widget. It covers moves from Claude Opus 5.5, from earlier Opus models, and from Claude Sonnet 5 or later. It includes the new model ID, thinking block rules, the request settings that return errors, and a checklist for each starting model.

The route-planning agent is outside that guide. For Claude Managed Agents, the team follows the separate steps for moving an agent to a new model.